**Q: I'm a buyer, so output against plan doesn't mean much for my work. What does Claude for Manufacturing put in the chat summary when it compares supplier bids?**

The supplier bid comparison is one of the reports that Claude for Manufacturing treats as read on a page, so the reply is a short summary when the full page was written somewhere you can open. The plugin's shared reply rules fill three of the summary's slots with sourcing content. The headline is the provisional recommendation and its main tradeoff. The exceptions are the requirements still open before an award. The decision waiting is the next-step question. Fuller explanation stays on the page.